"Do we have to rerun the whole suite?" asked a tech lead at a travel booking company, after an ambiguous comparison of his agent system before and after a change.

Under the single-agent-loop skill in Anthropic's single-agent-loop-kit, the rerun covers chosen tasks only. Claude picks two kinds. The first is each task whose score changed in a single rep, meaning one repetition. The second is each task the change should not touch whose route, the path of agents it went through, changed anyway. The skill describes four more reps of each as a reasonable start.

Since the rerun is a paid run, its size comes from the estimate script:

```text
estimate.py <flow dir> <variant> --only <ids> --reps 4
```

This gives the size of each side of the rerun. The flow dir is the folder holding one subfolder per variant.